Anthropic's Enterprise AI Transformation Guide for Life Sciences opens with a claim about adoption: life sciences organizations are putting frontier AI into the hands of their scientists and regulatory teams. According to the guide, the early movers among these organizations are seeing real gains in how quickly they can work.